**Two identifiers, two namespaces: agents and sessions in Claude Managed Agents (Go)**

A Go program that uses Claude Managed Agents handles two kinds of object. The *agent* is the reusable, versioned configuration that holds a model, a system prompt and tools. The *session* is started from an existing agent and receives events such as user messages. The Anthropic Go SDK mirrors this split in its beta namespaces, and the namespace tells you which ID a call expects.

Everything that manages the agent's life sits under `client.Beta.Agents` and is addressed by agent ID: `Update`, `Archive` and `Versions.ListAutoPaging`. The existence of a version list follows from how agents change. A version is immutable once created. When an update alters something, for instance the system prompt, the result is an additional version, and the previous one keeps its contents. Archiving is the briefest call in the group, with an empty params struct and two return values:

```go
_, err = client.Beta.Agents.Archive(ctx, agent.ID, anthropic.BetaAgentArchiveParams{})
if err != nil {
    panic(err)
}
```

Talking to a running session happens elsewhere, under `client.Beta.Sessions.Events`, and the second argument is a session ID. A full send of one user message reads:

```go
_, err = client.Beta.Sessions.Events.Send(ctx, session.ID, anthropic.BetaSessionEventSendParams{
    Events: []anthropic.BetaManagedAgentsEventParamsUnion{{
        OfUserMessage: &anthropic.BetaManagedAgentsUserMessageEventParams{
            Content: []anthropic.BetaManagedAgentsUserMessageEventParamsContentUnion{{
                OfText: &anthropic.BetaManagedAgentsTextBlockParam{
                    Text: "Review the auth module",
                },
            }},
        },
    }},
})
if err != nil {
    panic(err)
}
```

When reading unfamiliar code, check that `agent.ID` accompanies the `Agents` lifecycle calls and `session.ID` accompanies `Send`.